A verified K-12 educator in the United States can use Claude without paying until the free period ends on July 30, 2028. It makes no difference whether the teacher registers alone or the school or district creates one organization for all of its staff, because both paths are covered. The program that provides this free access is Claude for Teachers.